When a teacher flags a strange quiz question, the team behind a homework-helper app wants to trace it to the exact API call. The parsed message from `client.messages.create()` gives them Claude's text, and they also want the HTTP headers that came with it.

The Anthropic Python SDK exposes the raw HTTP response through `.with_raw_response`, a property available on a resource such as `client.messages` and on the client itself. Calling a method through it returns an object with headers and other metadata. Its `parse()` method yields the object that `messages.create()` would have returned, so one call provides both.

```python
from anthropic import Anthropic

client = Anthropic()
response = client.messages.with_raw_response.create(
    max_tokens=1024,
    messages=[{"role": "user", "content": "Write a fractions question"}],
    model="claude-opus-5-6",
)

print(response.headers.get("request-id"))
message = response.parse()
print(message.content)
```